Every request from a museum audio-guide script fails after the developer tries a new Claude model with the old "answer without reasoning" setting. The Claude API returns a 400 `invalid_request_error`:

```text
"thinking.type.disabled" is not supported for this model. Use "thinking.type.adaptive" and to minimize thinking, set "output_config.effort" to "low".
```

The message means that the chosen model always thinks. Swapping in `"between_tools"` won't get around it, because an always-thinking model returns the same message with that name in it.

Two fixes are open. The developer can stay on the model, leave out `thinking`, and lower effort:

```json
"output_config": {"effort": "low"}
```

Alternatively, the script can use a model that can turn off thinking, such as Claude Haiku 5.5, which takes `{"type": "disabled"}` at `high` effort or lower.